**Q: Am I right that a startup can leave the MVP stage even while the product still feels unfinished?**

Yes. Anthropic's "The Founder's Playbook: Building an AI-Native Startup" says the MVP stage ends when there is genuine evidence of product-market fit, no matter how finished the product feels. Declaring fit and moving on to the Launch stage is ultimately a judgment that combines founder intuition with the evidence collected.

The guide adds a condition: no single data point confirms product-market fit. It is a pattern, and it has to hold across multiple iteration cycles before you can definitively call it.